The common template set in the legal-clinic draft skill, from Anthropic's claude-for-legal repository, includes family, consumer and general litigation documents. Family law has the protective order petition, custody declaration, motion to modify and financial affidavit. Consumer law has the debt validation letter, FDCPA demand letter, answer to collection complaint and motion to vacate default. General litigation has three items: a motion template, a notice of appearance and a certificate of service.